**Q: We deploy Claude Code's `managed-settings.json` to `C:\ProgramData\ClaudeCode` on our Windows fleet. That's still a supported location, right?**

**A:** No. Claude Desktop once had a Windows fallback that read Claude Code's `managed-settings.json` from `C:\ProgramData\ClaudeCode`, but v4.16336.0, released on 2026-11-03, removed it. From that version on, the app no longer picks up a file left in that folder. Keep the file here instead:

```
C:\Program Files\ClaudeCode
```

That is the only folder that Claude Code itself reads for this file on Windows, so change your deployment to place `managed-settings.json` there.